You have updated your cloud policies, created an Amazon S3 bucket with its encryption key, and made the roles, and now you want a workspace to keep its Sealed Safety Data there. What remains is to connect the bucket in the Claude Console and get a passing test, after which the bucket can be used in a workspace. The test runs in the same place that hands out the setup file, a dialog named **Connect storage**. All of this falls under Enterprise Frontier Safeguards customer-owned storage, currently in beta.